**Code review: the cut in a Python keep-tail compaction loop**

This snippet uses the Anthropic Python SDK on the Claude API to summarize older turns and keep the last two verbatim, a technique called keep-tail compaction. Here `history` alternates one `user` message with one `assistant` reply and ends with a reply.

```python
KEEP_TURNS = 2
split = -2 * KEEP_TURNS
older, recent = history[:split], history[split:]
summary = client.beta.messages.create(
    model="claude-opus-5-6",
    max_tokens=16000,
    system=SYSTEM,
    betas=["compact-2026-09-04"],
    messages=older,
    compaction={"type": "summarize"},
)
if summary.stop_reason == "compaction":
    history = [{"role": "assistant", "content": summary.content}, *recent]
```

**Beta flag: correct.** The feature is a Messages API beta, and `compact-2026-09-04` is its required header. Beta headers unlock experimental features and new model capabilities ahead of their arrival in the standard API.

**Model: correct.** Claude Opus 5.6 is supported on the Claude API. The code could also target Opus 5.5, 5, 4.8, 4.7 or 4.6; Sonnet 5.6, 5.5, 5 or 4.6; Haiku 5.5; Fable 5.2, 5.1 or 5; or Mythos 5.2, 5.1, 5 or Claude Mythos Preview. Of all platforms, only the Claude API offers Mythos Preview for this feature.

**Cut position: correct.** Splitting four messages from the end puts the cut after an `assistant` reply and before the next `user` message. That matters if the app returns thinking blocks to a model with preserved thinking. Thinking in `recent` holds up only as long as the conditions for kept thinking are met, one of which constrains the cut, and a reply-to-user boundary passes it.

**Request for the author:** confirm that nothing edits `recent`. Kept turns should go back exactly as stored, including their thinking blocks.